An agency sells both a grant-writing helper and a donor-letter generator, each registered as its own OAuth app. To cut down on secrets, an engineer points both at the grant helper's credential. Charities that approved only the letter generator now get `403` refusals.

With linked billing (Claude Platform OAuth, beta, Claude API), a request billed to a customer has two requirements. It must name the user profile that the customer linked. It must also authenticate as the operator service account of the app the customer linked through, or with the access token of that connection, the record tying the customer's Claude organization to the profile.

Another app's service account gets `user_profile_billing_not_authorized` when the customer hasn't linked through that app. The engineer should send letter requests with the letter app's service account or the charity's token. Creating a new connection doesn't help.